An unhandled stop reason should halt a manual streaming tool loop, not fall through to tool execution. A Python loop on the Claude API handles values such as `pause_turn`, `end_turn`, `refusal` and `max_tokens` in their own branches, then treats whatever else remains as an early stop and raises. The collected tool call blocks are executed under exactly one value, `response.stop_reason == "tool_use"`.

```python
tool_uses = [b for b in response.content if b.type == "tool_use"]

if response.stop_reason != "tool_use":
    raise RuntimeError(f"stopped early: {response.stop_reason}")

for block in tool_uses:
    ...  # validate block.input, then run the tool
```